Fatima is reading through the pagerduty plugin in Anthropic's claude-tag-plugins repository before her team connects @claude to PagerDuty. In the list of endpoints she finds paths and request bodies, but nothing on how fast calls may be made or what a failure looks like.

That file, `references/api.md` in the pagerduty-api skill, leaves cross-cutting topics (rules that apply across many endpoints) to the skill's SKILL.md. The topics it defers are the `From:` header on mutations, the `{"id","type":"<x>_reference"}` body wrappers, bracket array params and curl `-g`, pagination and offset caps, rate limits, and the error envelope.

The reference points to operation 5 in SKILL.md, plus its Pagination, Rate limits, and Error handling sections. Fatima opens SKILL.md and reads Rate limits and Error handling for her two questions, keeping `references/api.md` for endpoint paths and bodies.